**Our middleware sorts failures by HTTP status. Which message thread errors land in which bucket?**

One code is a 404 and four are 400s. In the Claude API's beta message threads feature, `thread_not_found` has status 404 and `error.type` `not_found_error`. It means the API can't continue the thread, and you recover by sending the full conversation in a new create request (`"thread": {"type": "create"}`).

These codes have status 400 and `error.type` `invalid_request_error`:

- `thread_fingerprint_mismatch`
- `thread_already_continued`
- `thread_continue_in_flight`
- `thread_unsupported_request`

Because those four share both a status and a type, your middleware has to read `error.details.error_code` to tell them apart.